A graduate student named Wei has a tool on his lab's MCP server that analyses microscope samples one at a time. It begins with `def analyse_samples(count: int) -> str:`. He wants it to tell Claude Code "three done, four done" in the middle of the run rather than speaking only once at the end, so that the call doesn't time out.

In the MCP Python SDK, the first step is to start the function with `async def` instead of `def`. That change lets the tool send progress updates, short messages on how far along it is, while the function is still running. He also needs a `ctx: Context` parameter and calls to `await ctx.report_progress(...)`.

```python
from mcp.server.mcpserver import Context

@mcp.tool()
async def analyse_samples(count: int, ctx: Context) -> str:
    """Analyse samples one at a time."""
    for sample in range(1, count + 1):
        await analyse(sample)  # Wei's own function
        await ctx.report_progress(sample)
    return "All samples are analysed."
```